**How to take a web app from start to deployment with the Domino Data Lab plugin for Claude**

The Domino Data Lab plugin in the Claude marketplace has several parts for web applications that run behind Domino's reverse proxy. One way to combine them follows.

**1. Create the application.** Run this command:

```
/domino-app-init
```

It initializes a new Domino-ready web application built with Vite+React, Streamlit, Dash or Flask. It also configures proxy-compatible settings and the `app.sh` file.

**2. Check the deployment details.** The `domino-apps` component covers deploying web applications to Domino Data Lab, and its particular expertise is React apps built with Vite behind the reverse proxy. Its topics include `app.sh` configuration, port configuration, base path handling for SPAs (single-page applications) and CI/CD.

**3. Deploy.** The `domino-deploy` agent specializes in deploying applications, models and endpoints to Domino. Its description says to use it proactively when deploying React, Streamlit or Dash apps, publishing model APIs or configuring deployments.

**4. Investigate proxy or routing trouble.** Run this command:

```
/domino-debug-proxy
```

It analyzes `vite.config.js`, `package.json` and `app.sh` and looks for misconfigurations.

**5. Troubleshoot other failures.** The `domino-debug` agent has a wider scope, which takes in app deployment problems, job failures, environment build errors and connectivity issues. Its description likewise calls for proactive use when troubleshooting errors.